Two operations on thinking blocks break preserved thinking on the Claude API. Removing a thinking block from the middle of the conversation history invalidates every thinking block after it. Putting a removed thinking block back invalidates the blocks that were produced while it was gone. With blocks A, B, C and D, deleting B alone invalidates C and D. If A is left out, E is then produced, and A is later restored, E becomes invalid.